# Design note: what changes, and what persists, when the unified HIPAA configuration is applied

The unified HIPAA configuration is a Claude Enterprise organization setting for organizations with protected health information and a Business Associate Agreement (BAA) with Anthropic. This note sorts its effects on Claude Code by whether they can be reversed.

**Permanent effects.** While the configuration is unapplied, **Organization settings > Data and privacy** can show a row whose title ends in "HIPAA configuration" with an **Apply** button. Only the Primary Owner can use it, and there is no way to undo it. A grayed-out button explains itself when the Primary Owner hovers over it. An organization that has Zero Data Retention for Claude Code also loses it on applying, and that loss is irreversible too.

**Adjustable effects.** Applying can turn off cloud sessions, cloud scheduled tasks, and Remote Control, though any that were on and available to members can remain on. All three toggles need a check afterward, and whichever ones policy disallows should be turned off. **Cloud sessions** and **Remote Control** are at **Organization settings > Claude Code**, and **Scheduled tasks** is at **Organization settings > Capabilities > Automation**. The built-in GitHub integration at **Organization settings > Connectors** turns off, which stops developers from connecting a github.com account.

**What persists.** A GitHub account that a developer connected beforehand still lets cloud sessions and cloud scheduled tasks clone and fetch. They can also push to non-public repositories in the organization's linked GitHub accounts when the Claude GitHub App has access to those repositories. Sessions and scheduled runs that began before the change, or just after it, aren't stopped, and they can retain the network access they had earlier.